The ad-manager skill in Anthropic's Small Business plugin handles ad visuals in two ways, depending on whether Canva is connected. With Canva connected, Claude is told to generate the asset. Without it, the creative brief, a written specification of the visual, becomes the deliverable: Claude hands it to the owner or their designer, and the skill counts that as complete work.